"I searched the public MCP registry for SAP and found nothing official" is an acceptable report only if a registry search is what ran. By the same logic, Claude may not say it looked at a customer's connector directory, or give a count of installed connectors, without having queried the account's own connector listing during the run, and seeing tools loaded in the session is no substitute. Any access option left unchecked is marked not checked, along with why. These rules tie each entry in the connection plan to a real call, and they come from the `custom-connector` skill of Anthropic's Claude for Manufacturing plugin.